The Claude API's web search tool returns results that are billed on the input side of the token ledger. This applies at two points. Within one turn, results already retrieved count as input tokens while Claude continues to search. In later turns of the same conversation, they count as input tokens as well. These token costs come in addition to the tool's fee of $10 USD per 1,000 searches.